**Before we hook an AWS KMS key up to Claude, is there any log noise I should warn our on-call team about?**

Yes, one pattern in CloudTrail. Every time a customer-managed encryption key (CMEK) from AWS KMS is checked in Claude, CloudTrail records four access-denied errors. They are expected behavior, and you can filter them out.

Tell the team to expect four per check, so three checks would leave twelve such entries. To see whether a check actually passed on Claude Platform, look at the **Encryption keys** list in the Claude Console after clicking **Verify**: it shows **Connected** on success and **Connection failed** otherwise.